**Our chat UI draws hollow grey bubbles before Claude Mythos 5.1's tool calls. How do we fix that?**

Those bubbles are most likely progress update blocks with no text. Progress updates, a beta feature of the Claude API, are notes between tool calls that Claude Mythos 5.1 and the other supported models write as `thinking` blocks. On these models `display` defaults to `"omitted"`, and that value leaves update blocks empty.

Two changes help. To get text, set thinking `display: "updates"` and send the `thinking-display-updates-2026-08-18` beta. Separately, make the renderer skip any `thinking` block whose text is empty. The second change matters even after the first, because an update block may come back blank no matter which `display` value you choose.